An insurance quoting startup runs Claude through Claude Platform on AWS. A developer there is asked to find out how much the team uses Claude Code, and she begins sketching a script against a usage endpoint that a friend at another company recommended.

The endpoint her friend uses is the Claude Code Analytics API, `/v1/organizations/usage_report/claude_code`, which returns daily aggregated Claude Code metrics. It is available on the Claude API. Her company's setup takes a different path: users of Claude Platform on AWS view Claude Code usage on the **Usage** page in the Claude Console instead.

She can set the script aside, open the Claude Console, go to the Usage page, and read the team's Claude Code usage there. Her friend's approach, with an Admin API key and a `starting_at` date, applies to organizations on the Claude API.